**The `org:admin` OAuth token and service accounts**

An `org:admin` OAuth token is the credential that the Claude Admin API demands for creating service accounts and for configuring workload identity federation (WIF) issuers and rules. API keys, admin keys included, are refused on those endpoints. The default Python SDK client reads the token from `ANTHROPIC_AUTH_TOKEN`, but it uses the API key instead when `ANTHROPIC_API_KEY` is also set.

```python
sa = client.beta.organization.service_accounts.create(name="inference-worker", organization_role="developer")
```

This call exists in SDK releases from August 26, 2026 on.